An auto repair shop returned a wrong alternator, and the parts vendor sent a document reducing what the shop owes. The shop manager is tempted to knock that amount off whatever invoice is next in the pile. That document is a credit memo, and the ap-processor skill in Anthropic's small-business plugin has a rule for it. Claude records a credit memo as a negative bill against the same vendor. The skill's coding rules add a firm prohibition: "Never net it silently into an unrelated invoice." The alternator credit therefore appears as its own entry under the parts vendor, and the other invoices keep their original amounts. Credit memos are one of the categories that the rules say routinely go wrong.